**Code review: assumptions in a Python audit script for Claude Tag**

The script decides which values to re-check after applying configuration with the Claude Tag API (beta, Claude Enterprise only). It assumes that read-only mode, which refuses certain manual changes in claude.ai and Slack, protects these constants:

```python
LOCKED_SETTINGS = {"enabled", "guest_policy", "reply_mode"}
SCOPES = ["channels", "workspaces"]
SKIP_BUNDLE_CONTENTS = True
```

**`LOCKED_SETTINGS`: drop `reply_mode`.** You're right about `enabled` (whether Claude is on) and `guest_policy` (the guest policy): manual changes to both are refused without exception. The reply mode is different, since people may still change it. If someone does so after our write, their value replaces ours because the later change wins, and this script would never notice.

**`SCOPES`: incomplete as a description of the rules.** They also cover group direct messages and the Slack defaults, meaning Claude Tag's **Slack** page in claude.ai. Please rename the list or explain the omission in a comment.

**`SKIP_BUNDLE_CONTENTS`: should be `False`.** The mode leaves Bundle access partly open. In claude.ai, an organization owner or Claude Tag admin can create a Bundle or alter its instructions, repositories, plugins, credentials, and domains. Some other people can make limited changes, and anyone who can edit a channel can change what that channel's own Bundle holds. Each of those edits can affect what Claude can use in a channel.

**Missing case: the mode is off.** Then nothing in `LOCKED_SETTINGS` holds, because people can replace any setting or Bundle attachment.

**Known gap to document.** Claude Tag settings that the API doesn't manage stay editable by an organization owner and by others who can save them on a channel.